**Review comments on a draft team guide to Claude Code's `/code-review`**

The draft under review:

```text
1. To add our rules, edit the SKILL.md that /code-review uses.
2. /code-review is built in, so it can't be swapped out.
3. Once we use /code-review, every GitHub PR is reviewed for us.
4. For cleanup, run /verify.
```

**Line 1:** That file doesn't exist. `/code-review` is a bundled skill, which means Claude Code carries its instructions internally and puts no `SKILL.md` on disk. Project rules for reviews belong in a `REVIEW.md` file, so please point readers there.

**Line 2:** Being built in prevents editing, but replacement is possible. Writing a project skill or a personal skill with the name `code-review` replaces the `/code-review` command.

**Line 3:** This mixes up two products. `/code-review` is a command that works in a Claude Code session on your branch's changes or on a target you give it, such as a pull request number. The service that reviews every pull request on GitHub for an organization is Code Review, which is managed and must be turned on by an Owner or Claude Ship admin.

**Line 4:** Wrong command. `/simplify` is the cleanup-only review, and it applies the fixes it finds. `/verify` runs the app to confirm that a change works.

Suggested revision:

```text
1. Add our review rules to REVIEW.md.
2. To replace /code-review, write a skill named code-review.
3. For reviews on every GitHub PR, ask an Owner to turn on Code Review.
4. Run /simplify for cleanup and /verify to confirm a change works.
```